**Does Anthropic's Terraform provider have a sample where one agent coordinates others?**

It does. The example is named `multi-agent-team`, and it creates a coordinator agent with two specialists. It belongs to the Claude Managed Agents group of examples in the `anthropics/terraform-provider-anthropic` repository, in the directory `examples/managed-agents/multi-agent-team/`. The configuration is complete, so you can copy it and run it with `terraform init` and `terraform apply` once your organization ID is set in `TF_VAR_organization_id`. An API key or profile for the target workspace is the credential it needs.